**The agent toolset as a requirement for memory**

The agent toolset, which includes the file tools a Claude Managed Agents agent uses on its sandbox filesystem, is also how the agent reads and writes a mounted memory store (beta). It must be enabled during agent creation for these interactions to work. Memory reads and writes appear in the session's event stream as ordinary `agent.tool_use` and `agent.tool_result` events, for whichever tool touched the mount. On Amazon Bedrock the arrangement differs: the agent gets to a store through memory tools run by the service.